A firmware engineer named Hiro remembers a useful conversation about a sensor driver, but when he runs `claude --resume` in his tools folder, the list doesn't include it. It does include an entry tagged `bg` and one he started from a different folder, which puzzles him.

The list is Claude Code's session picker. A session is a saved conversation tied to a project directory, and Claude Code stores sessions per project directory. By default the picker shows two groups: sessions from the current worktree, including background sessions, which are marked `bg`, and sessions started elsewhere that added the current directory with `/add-dir`. The second group explains the entry from another folder. The driver conversation belongs to a different project, so Hiro can open the picker from that directory or press `Ctrl+A` to list every project on this machine.